**Claude Security: the models behind it**

Claude Security, Anthropic's vulnerability-finding product for code repositories, is powered by Anthropic's full family of models, and Claude Mythos is among them. Anthropic stated this in its October 21, 2026 announcement of the product's new version and added that no Cyber Verification Program access is required to use Claude Security.